With the `foundry` provider, a deployment name is the ID that a self-hosted Claude Managed Agents server can be told to use for a given model. You pair each model ID with its deployment name in a map in the settings file. The same map works for `bedrock` and `vertex`, where it pairs a model ID with the exact ID that the provider wants. That file-only setting is `inference.model_id_overrides`, and the `anthropic` and `gateway` providers don't use it.